**`helm list -n mcp-tunnel`**

This command reports the chart version of a Claude Enterprise MCP tunnel stack that was installed with `helm`:

```bash
helm list -n mcp-tunnel
```

Because tunnel stack releases are listed under their chart version, the version in the output tells you which release is installed. The command applies to installs made with `helm`. A Docker Compose deployment is identified differently, through the image digests in the `.env` file of its deployment directory.